**The zoom-meeting-sdk-android Skill**

Anthropic's GitHub repository anthropics/knowledge-work-plugins contains a partner-built Zoom plugin, a Claude plugin for planning, building and debugging Zoom integrations. One of the plugin's skills, `zoom-meeting-sdk-android`, is defined in the file `partner-built/zoom-plugin/skills/meeting-sdk/android/SKILL.md`. It is meant for native Android apps that embed Zoom meetings by means of the Zoom Meeting SDK for Android.

Four areas make up the skill's stated scope. The first is the meeting interface, in both its default UI and custom UI forms. The second is authentication, which combines PKCE (Proof Key for Code Exchange) with SDK auth. The third is the pair of flows for joining a meeting and starting one, and the fourth is integration with the Meeting SDK API.

The front matter at the top of the skill file sets `user-invocable` to `false` and lists six trigger phrases:

```yaml
name: zoom-meeting-sdk-android
user-invocable: false
triggers:
  - "meeting sdk android"
  - "zoom android sdk"
  - "android default ui"
  - "android custom ui"
  - "join meeting android"
  - "start meeting android"
```

The triggers track the scope closely. Two of them name the SDK and the platform, two name the UI modes, and two name the join and start flows.

For Zoom's own material, the skill names two web addresses as key sources. The Meeting SDK for Android documentation is at https://developers.zoom.us/docs/meeting-sdk/android/, and the API reference is at https://marketplacefront.zoom.us/sdk/meeting/android/index.html. Alongside them it lists `../SKILL.md`, one directory up, as the broader guide.